**We never ran `helm install`; our Claude Enterprise MCP tunnel stack went in with `kubectl apply`. How do I stop it for removal?**

Use the Helm scale-and-wait commands, leaving out `helm uninstall` and the `&&` that precedes it:

```bash
kubectl -n mcp-tunnel scale deployment/mcp-tunnel --replicas=0
kubectl -n mcp-tunnel wait --for=delete pod --timeout=330s \
  -l app.kubernetes.io/instance=mcp-tunnel,app.kubernetes.io/component=gateway
```

When the pods are gone, delete the resources in this install's manifests from the cluster. Kustomize installs count as `kubectl apply` here.

Argo CD installs use the same two commands with two differences: turn off automated sync before you start, and finish by deleting the install's Application once the pods are gone. Replace `mcp-tunnel` with the install's name if it has another one.